**Getting a new signing secret for an organization webhook endpoint**

When an organization webhook endpoint needs its signing secret regenerated, the request is a POST to /v1/organizations/webhooks/{webhook_endpoint_id}/regenerate_signing_secret. Anthropic's Python SDK types the response as `BetaOrganizationWebhookEndpointSigningSecret`, not as the `BetaOrganizationWebhookEndpoint` that retrieving or updating an endpoint returns. The operation has a dedicated beta method on the SDK client `client`, which takes only the endpoint ID: `client.beta.organization.webhooks.regenerate_signing_secret(webhook_endpoint_id)`.

```python
webhooks = client.beta.organization.webhooks
signing_secret = webhooks.regenerate_signing_secret(webhook_endpoint_id)
# BetaOrganizationWebhookEndpointSigningSecret
```